Industry context and competitive positioning are presented in a financial data pack through a blend of tables and narrative text, with citations for the market data. The sheet describes how large the market is and how it is growing, surveys the competitive landscape, analyzes market share, and sets out industry benchmarks and peer comparisons. The regulatory environment is covered only when relevant. In the datapack-builder skill from the anthropics/financial-services GitHub repository, this is Tab 7, Market Analysis.